While on call, a support engineer for a recruiting platform finds that interviewers can't enter their browser-based video rooms. Some tickets report `3265`, others `3623`, and one reports `3713`. She wonders whether she is facing three bugs.

The error-code reference for the Zoom Meeting SDK for Web, included in the Zoom plugin for Claude in Anthropic's knowledge-work-plugins repository, narrows it to two. Code `3265` TOKEN_ERROR means token validation failed, and `3623` TOKEN_ERROR_ALT is its alternate with the same fix. For both, she should check the format and expiry of the ZAK or OBF token. These are the two token types an app passes when joining, in the `zak` or `obfToken` join parameter.

Code `3713` NO_PERMISSION is separate. It means the permissions are insufficient, so the solution is to verify the account's permissions and scopes.